For polished headshots, the Claude marketplace offers a sample request that asks for portrait refinement by name: "Use portrait refinement to edit these headshots." The wording is plural, so it refers to more than one headshot. It appears on the listing of Adobe for Creativity, a plugin that collects Adobe Creative Cloud tools for images, vectors, design, and video.